Lena is a designer who edits front-end files now and then and reaches for the trackpad by habit. When Claude Code shows her a list of file suggestions, she counts down the rows with her eyes and wishes she could point at the one she wants.

She can, provided Claude Code is using fullscreen rendering, one of its two renderers alongside the classic one. In fullscreen rendering, both the `/` command list and the `@` file suggestion list respond to the mouse. Hovering over a row highlights it, and clicking the row accepts it. To mention a stylesheet, Lena types `@`, moves the pointer to the path, and clicks. The same motion picks a command after she types `/`. Running `/tui` with no argument tells her which renderer is active.